Fine-grained tool streaming becomes a per-tool setting for code migrating from Claude Opus 4.5 or earlier to Claude Fable 5.2. Remove the `fine-grained-tool-streaming-2025-05-14` beta header, then turn the feature on for each user-defined tool that needs it. The same code should parse tool input with a standard JSON parser. Code that comes from Claude Opus 4.1 or earlier has an additional tool-handling step: wherever it matches a tool call's string parameters exactly, it must allow for trailing newlines.